Three compliance jobs draw on stored claude.ai content: exporting records for electronic discovery (eDiscovery), enforcing data loss prevention (DLP) rules, and responding to an account deletion. A Claude Enterprise organization can support each of them with the chat, file, project and attachment endpoints of the Compliance API, which are offered to no other kind of organization. A reviewer who wants a transcript from a Cowork or Claude Code session should turn to session transcript retrieval instead, which is covered on its own.